The specialized Skills in Claude for Financial Services are aimed at institutional-grade analysis and frameworks. Two examples of the areas they cover are financial analysis and valuation. Users of Claude for Financial Services receive these Skills in addition to the financial data connections, so they are a separate part of the offering from the links to data providers.